The only safety step in a tabletop-campaign builder is confirming that a tool call has arguments. Claude Opus 5.6 saves adventure modules to disk through `write_file`, streamed from a hand-written Python SDK loop, and the developer suspects that one test is too thin.

With `eager_input_streaming` set on a tool, the Claude API sends input as it is generated and stops validating it. Each call should clear three gates before it runs:

1. The turn's `stop_reason` is `tool_use`.
2. `block.input` has the expected types, here a dict with string `path` and `contents`.
3. The model-supplied path resolves inside the project root.

```python
ROOT = Path.cwd().resolve()
target = (ROOT / args["path"]).resolve()
inside = target.is_relative_to(ROOT)
```

Here `args` is `block.input`. Gate three stays necessary after gate two passes, since `"../notes.txt"` is a perfectly good string and still points outside the project.